**Not every waiting call wants a confirmation**

Some calls that hold up a Claude Managed Agents session (beta) need approval, while others are custom tool calls that need a custom tool result. Both kinds show up in the same list, so filter it: confirm only the calls with an `evaluated_permission` of `ask`. The list arrives once the session runs out of other work with a call still pending. It is `stop_reason.event_ids`, found on a `session.status_idle` event that has `stop_reason.type` set to `requires_action`. A session using async tools might never emit that event.